Marta, a QA engineer at a recipe app, needs invented inputs that her script can pull apart without guessing where one value ends and the next begins. The Claude Cookbook notebook "Generate synthetic test data for your prompt template" (Python, Claude API) fixes the format in its meta-prompt, the instruction that asks Claude for a test case. Claude is told to output a `<variables>` block with one tagged block per variable, each holding a full, complete value. A variable is a double-bracketed placeholder in the template. For `{{INGREDIENTS}}` and `{{DIET}}`, the requested shape is:

```
<variables>
<INGREDIENTS>
[full value]
</INGREDIENTS>
<DIET>
[full value]
</DIET>
</variables>
```

With Claude's reply in `result` and a variable name in `var`, the notebook extracts each value like this:

```python
re.search(f"<{var}>(.*?)</{var}>", result[result.index("<variables>") :], re.DOTALL)
```